Cognition tries to implement a new Claude model in Devin, its AI software engineer, as soon as it has access, according to co-founder and CPO Walden Yan. Anthropic had asked how quickly a new model typically reaches Devin's production workflows. Yan attached a condition to the fastest path: if Cognition is confident that the model is strictly better than what it already has in production, it will usually make a straight swap on day one.